**Bringing back Claude's unprompted replies**

Last month Sofia, an editor at a trade magazine, told Claude to stay quiet unless tagged in the Slack message she shares with two writers. Deadline week has arrived, and she would like Claude to step in on its own again.

In Claude Tag, the mention-only setting for a group DM (a Slack direct message among several people) is reversible. While it is on, Claude still answers an `@Claude` mention, and it still reads replies in a thread that started with an `@Claude` mention. To have Claude reply without a mention again, Sofia mentions it and asks:

```text
@Claude go back to replying here without a mention.
```

Claude posts a new card, and she selects **Confirm** on that card. Selecting **Confirm** on Claude's card requires a connected Claude account in the organization and isn't open to Slack guests.